Finding out how a workflow run (an agent-written program executing on the server) ended in the Claude Managed Agents beta means reading the final event that the run sends on the session's event stream. There, a `result` object such as `{"type": "completed"}` sits beside the run's `wrun_` ID, the event's own `sevt_` ID, and a `processed_at` timestamp. The event's type is `workflow_run.status_ended`:

```json
{"type": "workflow_run.status_ended", "id": "sevt_...", "workflow_run_id": "wrun_...", "result": {"type": "completed"}, "processed_at": "..."}
```